A finance manager at an architecture studio is drafting next year's budget and needs to know what giving 30 staff an AI assistant would cost, and whether the firm is large enough to qualify.

Anthropic lists the Claude Enterprise plan at US$20 plus tax per seat per month, billed annually. Thirty seats come to US$600 a month before tax. That figure is not the whole bill, because usage is charged separately at API rates, based on what the team uses, so she needs a second budget line for it. The plan requires an annual commitment and a minimum of 20 seats, a threshold her studio clears. Usage limits apply, and price and plans are subject to change at Anthropic's discretion.